An hour after her organization accepted new terms, a developer on a seed company's planting-advice bot runs an event reader with the admin secret from her `.env` file. It fails with "Insufficient scope: Activity Feed".

Her Claude Console organization is linked to a Claude Enterprise parent organization, and the terms were the Enterprise Frontier Safeguards (EFS) and Enterprise Data Controls terms, which turn on the Compliance API. The secret predates the acceptance. An older key can fail with that error or with "Key not restricted to the organization".

The fix is a new Console Admin API key, created after accepting the terms on the Claude Console's Admin keys page:

```bash
export ANTHROPIC_ADMIN_KEY=sk-ant-admin01-...
```

The new key is restricted to her organization. It reads that organization's activity and can't read the other organizations under the parent.